Lucía's error handler searches message text for phrases to work out why a storage entry couldn't be removed from her agency's Claude organization. Checking the HTTP status alone doesn't help, because several different failures all arrive as 400.

There is a field made for this. Delete External Storage, the beta Claude API endpoint `DELETE /v1/organizations/external_storage/{external_storage_id}`, puts its specific error code in the response body at `error.details.error_code`. The values are `external_storage_in_use`, `external_storage_in_workspace_policy` and `invalid_storage_arn`, each with HTTP status 400, and `sandbox_egress_restricted`, with HTTP status 403. Lucía can branch on that field and drop the text matching. Her handler still needs a fallback path, because this endpoint, like any Claude API method, can also return the API's general HTTP errors.